A homework essay coach has a "hurry" button, and pressing it mid-chat makes the next request process the system prompt and the whole conversation again. Testers see the same thing when they flip the app's options for online research and source references.

All three controls map to Claude API settings that affect prompt caching, which reuses a stored request prefix in the order `tools`, `system`, `messages`:

- Switching between `speed: "fast"` and standard speed
- Enabling or disabling web search
- Enabling or disabling citations

Each one invalidates the system cache and the messages cache and leaves the tools cache valid. For web search and citations, the reason is that toggling them modifies the system prompt. The essay coach can ask students to choose these options when a session begins and then hold them steady, so later turns keep matching the cached prefix.